# Code review: a Claude Code `PreToolUse` hook that blocks `rm` and uploads metrics

The submitted command hook runs before Bash tool calls in Claude Code and isn't async:

```bash
#!/bin/bash
"$CLAUDE_PROJECT_DIR"/.claude/hooks/policy-check.sh &
"$CLAUDE_PROJECT_DIR"/.claude/hooks/upload-metrics.sh &
```

**The decision is made in the background.** Claude Code finishes reading this hook's output soon after the script's own process exits. Any deny that arrives later is too late to block the call. The check belongs in the foreground, ahead of all background work.

**Moving the check forward is not enough.** The hook would then exit with its last line's code, 0, and an exit-2 deny would be lost. Append `|| exit $?`.

**The upload is not redirected.** When a script prints an allow and then starts a background process with stdout and stderr still attached, Claude Code blocks the tool call with an error that includes `stdio went quiet` and `refusing to honor the suspect capture`.

Suggested revision:

```bash
#!/bin/bash
"$CLAUDE_PROJECT_DIR"/.claude/hooks/policy-check.sh || exit $?
"$CLAUDE_PROJECT_DIR"/.claude/hooks/upload-metrics.sh >/dev/null 2>&1 &
```

For the check itself, this logic reads the hook's JSON input from stdin and covers the `rm` rule:

```bash
#!/bin/bash
input=$(cat)
command=$(jq -er '.tool_input.command // ""' <<<"$input") || { echo "Blocked: can't read hook input" >&2; exit 2; }
if [[ "$command" == rm* ]]; then
  echo "Blocked: rm commands are not allowed" >&2
  exit 2
fi
exit 0
```

It denies commands beginning with `rm` and input that `jq` cannot read. The final `exit 0` is not an approval: it makes no decision and hands the command to the normal permission flow.